Five research firms have sized the same market, and an equity research analyst has five different answers: $14.9bn, $18.3bn, $21.1bn, $21.2bn and $22.1bn. He has room for one entry on the slide and is tempted to drop the lowest estimate.

For market size, the method in Anthropic's Pitch Agent plugin keeps every estimate. The Calculation Verification Reference in its pitch-deck skill (GitHub repository anthropics/financial-services) defines the size consensus, meaning the combined figure across several estimates, as the full min-max range across all sources. Its example uses those five numbers:

```
Sources: $14.9bn, $18.3bn, $21.1bn, $21.2bn, $22.1bn
Consensus: $15-22bn (rounded to nearest $1bn)
```

The smallest value, $14.9bn, sets the low end and the largest, $22.1bn, sets the high end. After rounding to the nearest $1bn, the analyst's slide reads $15-22bn.